**`wrangler dev` and `wrangler deploy`**

`npx wrangler dev` and `npx wrangler deploy` are the run and deploy commands for a Cloudflare Workers MCP (Model Context Protocol) server in Anthropic's `build-mcp-server` skill. The first serves the project locally at `http://localhost:8787/mcp`. The second publishes it and prints the live URL, which is what users paste into Claude.

```bash
npx wrangler dev     # → http://localhost:8787/mcp
npx wrangler deploy  # → https://my-mcp-server.<account>.workers.dev/mcp
```